Lena maintains a help desk bot for a university library, built in Python with Claude on Google Cloud's Vertex AI. When Claude asks her code to look up the time, she runs the function and then pastes a sentence into the chat: "By the way, the function said 12:47:13."

Claude's tool use workflow has a dedicated structure for this reply, the tool result block. It is marked with `"type": "tool_result"` and has three properties:

```python
{
    "type": "tool_result",
    "tool_use_id": response.content[1].id,
    "content": "12:47:13",
    "is_error": False
}
```

`tool_use_id` must match the ID of the tool use block in which Claude requested the call, here the block at `response.content[1]`. `content` is the function's output converted to a string, and `is_error` is set to true if an error occurred during execution. Lena replaces her pasted sentence with this block.